Blocking an MCP server named memory can now also switch off Claude's own memory outside Code, Anthropic said in its Dec 10, 2026 changelog. This affects organizations that route Claude Desktop's inference through a provider they configure, running version 19.9903.0 or later of Claude Desktop on third-party (3P). If an admin already blocked that server through `disabledBuiltinTools`, the entry that now does both jobs is `mcp__memory`.